When an Etsy seller wants to add options, sizes, colours or different prices to a listing, the choices can be set up as variations such as size, colour, material or style. Every combination then carries a price and stock of its own. Inside Variations & Personalization for Etsy, a plugin listed in the Claude marketplace, this job belongs to the skill named `add-variations`.